**So the MakeBox plugin for GoHighLevel can queue a text for Monday and also cancel it if plans change?**

That's correct. In Conversations & SMS for GoHighLevel, the `schedule-message` skill schedules one GoHighLevel SMS or email for a later date and time. It can also show which scheduled messages wait for a given person, and it can cancel them. These actions happen after approval. The skill's description points to requests like "send this tomorrow" or asking for a message to go out on Monday. The channels named for scheduling are SMS and email, and each scheduling request covers a single message.